**Workflows as the organizing idea in Claude Cowork**

"The monthly board cycle for the CFO's office", "equity research for our fund" and "renewal prep for our customer success team" each describe a workflow that belongs to a particular team. In Claude Cowork, a package of skills organized around work like that is a plugin. The workflow focus stays the same whether the skills follow one another as steps or stand independently.